A platform team keeps a folder on disk with custom commands that it built as a Claude Code plugin. Ravi is writing a Python service on top of Claude and has started to copy each command's logic into his own code by hand.

He can load the folder instead. Version 0.1.5 of the Claude Agent SDK for Python added programmatic loading of Claude Code plugins, which let SDK applications extend their functionality with custom commands and capabilities defined in plugin directories. Plugins are specified in the `plugins` field of `ClaudeAgentOptions`, using the `SdkPluginConfig` type, which supports loading local plugins by path. Ravi makes sure that his service runs 0.1.5 or later, describes the team's plugin directory by its local path in a `SdkPluginConfig`, and supplies it through `plugins`.